**Two of our teams will run self-hosted Managed Agents workers on Claude Models on Google Cloud (Anthropic managed). I figured a workspace each would keep their access apart. Is that enough?**

Separate workspaces in one project won't separate them. A self-hosted worker, the process that runs an agent's tools on your infrastructure, needs `roles/claude.user` on the Google Cloud project, and that role covers every workspace the project contains. A worker belonging to one team would therefore have access that spans the other team's workspace too. The boundary to use is the project: give each team that needs separate access a project of its own. Plan for the consequence, which is that each such team also ends up with its own Anthropic organization.